**Why a Messages request lost its model and messages**

A developer tries to tack one undocumented field onto a `client.messages.create()` call in the Anthropic TypeScript SDK, using the request options in the last argument. The request then goes out without `model` or `messages`. The cause is that one of those options overwrites the complete request body instead of extending it, and that option is `body`. An undocumented parameter can sit among the normal parameters instead, marked with a comment:

```typescript
client.messages.create({
  // ...
  // @ts-expect-error baz is not yet public
  baz: "undocumented option"
});
```